**We use a bearer token with Claude Desktop on Bedrock and never listed any models. I set a region, so every request is processed there, right?**

Not necessarily. In Claude Desktop on 3P with Amazon Bedrock, when there is no `inferenceModels` list, the model picker can offer every Claude inference profile that your account lists. That includes profiles whose IDs start with `global.`, and a new session can start on a `global.` profile. AWS can process a request to a `global.` profile in any commercial AWS Region.

To limit the models that sessions and sub-agents run on to one prefix, such as `eu.`, set `inferenceModels` to inference-profile IDs with that prefix only.